**How to prepare a long agent turn for the 1-hour sandbox limit**

In self-hosted Claude Managed Agents on Kubernetes and Docker Compose, a sandbox (the environment where the agent works) stops after about 1 hour. This happens even partway through a turn, and no setting alters it. The turn resumes in a new sandbox, typically within about 2 minutes on Docker Compose and 6 minutes on Kubernetes. Your client receives no event about the change.

1. **Direct work files to `/workspace`.** They survive the switch, including files left by the tool call that was cut off. Anything in `/tmp` is lost.
2. **Have the agent ship results as it goes.** Ask it to upload or push its work at intervals through the turn.
3. **Don't count on background commands.** The new sandbox doesn't restart them.
4. **Account for memory stores.** Changes that haven't been saved when the sandbox stops are lost.
5. **Avoid commands that do harm when repeated.** An interrupted tool call runs again from the beginning.
6. **Expect an error for approved calls.** If your client approved the interrupted call, it returns an error in place of a rerun.

An instruction to the agent might read:

```
Keep all intermediate files in /workspace, never in /tmp.
After each completed step, commit and run git push.
Avoid any command that would cause harm if it ran twice.
```